**Onboarding new hires without waiting on IT**

An HR specialist at a growing construction company, Aisha, files a ticket each Monday asking IT to invite new employees to Claude and remove people who left. Her manager would like only to look at the member list.

Aisha's need matches the User Management admin permission in a Claude Enterprise custom role. It lets a member invite members, change member roles, remove members, and manage pending invitations, and it is required for the Members page in organization settings. It applies once her role is set to "Custom." It can't grant or revoke the Owner, Admin, or Primary Owner built-in roles.

Her manager's request can't be met this way. User Management has only a Manage level, and the Members page has no view-only mode, so granting it would give the manager the same editing powers.